`storage_not_ready` and `grant_required` both relate to buckets in Enterprise Frontier Safeguards (EFS) on Claude Platform, yet a platform handles them differently. The first is a 503 error on Messages API requests after a workspace gets a bucket: try again in a minute, and verify the setup before sending real traffic. The second can appear when the platform registers a customer's bucket with their user profile ID: contact the Anthropic account team, and don't retry without the user profile ID.